**Prompting skills taught in Claude 101**

Claude 101 on Claude Academy includes prompting among its learning goals. By the end of the course, learners should be able to write clear prompts for Claude and to refine a prompt when the results miss. The course also teaches them to apply the AI Fluency framework, with the aim of getting better outcomes from Claude.